**`assess_risk_level` in Anthropic's Python moderation example: arguments and return order?**

The signature is `assess_risk_level(message, unsafe_categories)`. The first argument is the text to check, and the second is your collection of unsafe category names, such as `"Hate"` or `"Violent Crimes"`. The function builds a prompt from both, has Claude (`claude-haiku-4-5-20251001` in the example) evaluate how risky the message is, and parses the JSON reply. It returns three values in this order: `risk_level, violated_categories, explanation`.

```python
for comment in user_comments:
    risk_level, violated_categories, explanation = assess_risk_level(
        comment, unsafe_categories
    )
    print(f"Risk Level: {risk_level}")
    if violated_categories:
        print(f"Violated Categories: {', '.join(violated_categories)}")
    if explanation:
        print(f"Explanation: {explanation}")
```

The `if explanation` check matters because the prompt asks for an explanation only when the risk level is greater than 0.